Rotating filler text such as "Working on it" is how a theatre ticketing concierge covers the gaps while Claude Sonnet 5.5 checks seats and prices. The developer would prefer real notes, but few arrive.

The real notes are progress updates, shown on the Messages API with `thinking.display` set to `"updates"` and the beta `thinking-display-updates-2026-08-18`. Getting more of them takes two stages.

First, the system prompt states when they should appear, such as before the first tool call and at the end. As an argument to `client.beta.messages.create` in the Python SDK:

```python
system="Post an update before your first tool call and at the end.",
```

Second, if a turn still goes quiet, the app counts the tool-calling steps that passed without a note and sends a turn-scoped system message, one that applies to that turn, asking Claude for an update.